The MeetGeek MCP Server exposes core features of MeetGeek, the AI-powered meeting assistant. These include meeting management, detailed metadata, full transcripts, summaries, highlights, insights, team-level views and recording uploads. According to its Claude marketplace listing, access to these features lets teams automate post-meeting workflows and extend MeetGeek's value beyond its native interface.